`/corporate-legal:matter-workspace new <slug>` runs an intake interview when it creates a matter in the claude-for-legal corporate-legal plugin. The interview asks for the client, the counterparty (there may be several), the matter type and the confidentiality level. It also asks for key facts in 2–5 sentences covering what the matter is about, who the stakeholders are and what is at stake, for matter-specific overrides to the practice playbook, and for the slugs, or short names, of related matters.